**Incident follow-up: gaps in a TypeScript client for Claude Managed Agents**

**Background.** Our agent runs on Claude Managed Agents (beta), where Anthropic hosts the surface and executes the tools. The agent is stateful and managed on the server, its config persists, and every session has its own sandbox. Our TypeScript client starts sessions and streams their events.

**What went wrong.** After a dropped connection the client reconnected and its event display had gaps. Separately, the UI showed queued and processed items in the same way.

**How we investigated.** We asked Claude in Claude Code to debug the Managed Agents client. That request was enough to activate the `claude-api` skill, an Agent Skill of API reference material, which loads automatically when someone asks for help building, debugging, or optimizing with Managed Agents, the Claude API, or an Anthropic SDK. Unrelated general programming, ML, or data-science questions do not load it.

**Relevant material in the skill.** Two of its client patterns match our symptoms: lossless stream reconnect, and the `processed_at` gate that distinguishes queued from processed. The remaining patterns deal with interrupts, file-mount pitfalls, and credentials. Its per-language docs cover creating persistent agents, starting sessions, streaming events, and handling tool confirmations.

**Actions.**

1. Rework reconnect and status display using those two patterns.
2. Run `/claude-api managed-agents-secure`, available in the skill bundled with Claude Code. It makes no changes; it compares the agent's settings with the "Secure your Managed Agents deployment" guide.
3. Set up the next agent with `/claude-api managed-agents-onboard`, the interview-driven walkthrough for a new Managed Agent.
4. Before deploying to a second platform, confirm that it supports Managed Agents, using the deployment constraints in the skill. If it does not, build that deployment on the Messages API with tool use.